# Is AI Fluency for Scientists (beta) the right course for you?

AI Fluency for Scientists is a Claude Academy course, currently in beta. It is a structured program that teaches scientists to approach their work in an AI-fluent way. Check it against your situation with the questions below.

**Do you work in the life sciences?** The course is written for working scientists in that area, whether their work is at the bench, computational or clinical.

**Have you never used an AI tool?** That is no obstacle, because the course requires no AI experience.

**Can you spare about three hours?** The program runs to 40 lessons and about 3 hours in total.

**Do you need a credential at the end?** The course awards no completion badge, so it will not meet that need.

**Do these skills match what you are missing?** By the end of the course, a learner should be able to do three things:

- Get help with the analysis of sensitive data without sharing the data itself.
- Ask for answers that can be checked, meaning that the code, the assumptions and the sources are shown.
- Hand off an entire workflow, then test whether the result deserves trust.

**Do you use AI tools other than Claude?** The part titled "Build good habits for working with AI" teaches seven habits that apply to any task and any AI tool. It starts from the observation that the way you work with an AI affects the result as much as what you ask for.

**Are you worried about handing over your judgment?** Those seven habits are meant to improve results while the thinking and the decisions remain with the scientist.